An immigration clinic student has a list of statutes and case law areas from the legal-clinic plugin and is tempted to paste them straight into an internal memo. The list came from `/research-start`, the command in Anthropic's claude-for-legal repository that produces a research roadmap of statutes to check, case law areas and search terms. The plugin's `/ramp` onboarding skill teaches students to verify every citation before it goes into anything, because `/research-start` gives leads, not authorities. The citations in a roadmap are unverified on purpose. A run such as this one only starts the research:

```
/research-start "habitability defense to eviction in [state]"
```

The student still confirms that each authority is current and applies to the case before citing it.